**Inspecting Agent SDK requests through your own gateway**

A gateway that you run and that records request bodies is one of two ways to see the requests Claude Code sends on behalf of a Claude Agent SDK application; raw request logging to a directory is the other. The recorded bodies reveal system reminders, such as CLAUDE.md content and hook output, which your code never sees in the message stream. To route traffic to the gateway, set `ANTHROPIC_BASE_URL` to the proxy's address:

```text
ANTHROPIC_BASE_URL=<address of the proxy that logs request bodies>
```